**Setting up Restrict to roles with Claude Tag access**

**Restrict to roles with Claude Tag access** is the Enterprise plan toggle that limits Claude Tag, Claude in Slack, by role. Setup spans three console pages:

1. On the **Slack** page's **Advanced** tab, under **Access**, an Owner turns the toggle on.
2. At `claude.ai/admin-settings/groups`, the admin creates groups and adds the relevant members.
3. At `claude.ai/admin-settings/roles`, the admin creates a custom role with the **Claude Tag in Slack** capability turned on or off, then chooses in the role editor which groups hold that role.